A catalog team at an auction house screens claude.ai uploads with a server that looks each file up in a slow inventory database. The developer wonders whether he can accept the request now and send his decision a few minutes later.

File checks don't work that way. In this Inference hooks feature, in beta for Claude Enterprise, Anthropic sends the file's details to the organization's AI security server and the upload waits. The server returns its verdict, `allow` or `deny`, within the **File verdict timeout (ms)** that the organization sets. If the server doesn't answer, the **Failure handling** setting determines what happens to the upload.

He should measure the lookup, set the timeout in milliseconds with that time in mind, and review **Failure handling** before going live. That setting is shared with prompt checks, so a change to it affects both.